A mistaken plan can archive Anthropic resources that you meant to keep. For anything where that must never happen, the Anthropic Terraform provider configuration should carry `lifecycle { prevent_destroy = true }` on the resource. Dropping a resource from Terraform's management is a separate case: when the resource should not be archived as it leaves, write a `removed` block that contains the following.

```hcl
lifecycle { destroy = false }
```